**Our hosted `marketplace.json` sits behind authentication. Do I put the auth headers in the `strictKnownMarketplaces` entry?**

No, the headers go under a different key. In Claude Code's managed `strictKnownMarketplaces` allowlist, which controls the plugin marketplace sources users may add, a `url` entry requires the `url` field:

```json
{ "source": "url", "url": "https://plugins.example.com/marketplace.json" }
```

For authenticated access, set the `headers` field in the marketplace's `source` object under `extraKnownMarketplaces`. In practice your settings mention the marketplace twice: the allowlist entry permits the URL, and the `extraKnownMarketplaces` entry carries the headers used to reach it.